A consultant's client boasts that AI agents now do much of its coding, yet results remain unpredictable. She needs language for the difference between more output and dependable output. The July 21, 2026 claude.com article on Datadog's Temper, a kernel that verifies and deploys agent-written specifications, supplies two terms. Mechanization means agents are doing more of the work. Industrialization means the work becomes repeatable, verifiable, controllable and scalable.

At Datadog this didn't happen all at once. The path to Temper led through three projects, each exposing the bottleneck for the next. Courier, introduced in 2024, was a distributed queuing system built by hand. BitsEvolve, built in September 2025, was a closed-loop evolutionary optimization harness limited by its feedback loop. Helix, a Kafka-comparable streaming service built mostly by Claude Code, still needed humans to ship it.